**Q: Am I right that switching risk posture to "conservative" in claude-for-legal's privacy-legal plugin means more activities get escalated for a privacy impact assessment?**

Yes, that is one of the effects. The privacy-legal plugin's practice profile sets risk posture to conservative, middle or aggressive, and the setting bears on processor obligations, cross-border transfers and retention. The `/privacy-legal:customize` skill uses the move from middle to conservative as an example and gives this wording for Claude's explanation: "I'll flag more activities for PIA escalation, recommend stricter SCC clauses, and be more conservative on retention." PIA stands for privacy impact assessment, and SCCs are standard contractual clauses.